**Q: In the Zoom Video SDK for Linux, setting the session's idle timeout to zero turns the timeout off entirely, right?**

Yes. The field is `sessionIdleTimeoutMins` on `ZoomVideoSDKSessionContext`, the structure you fill in before joining a session. It holds the session idle timeout in minutes, and according to the video-sdk/linux skill in the partner-built Zoom plugin (anthropics/knowledge-work-plugins), a value of 0 means the session never times out. The skill's own join example uses 40 minutes and notes the meaning of zero in a comment:

```cpp
ZoomVideoSDKSessionContext session_context;
session_context.sessionIdleTimeoutMins = 40; // 0 = never timeout
```

Set the value before the context is passed to `video_sdk_obj->joinSession(session_context)`.